Halfway through moving his team's Claude Design projects to claude.ai artifacts, a studio manager changed his mind and asked to halt the run, pressing stop more than once. Some artifacts still appeared afterwards, and he wonders whether his request registered.

His administrator can check the Claude Compliance API activity feed for `design_systems_migration_stop_requested`:

```http
GET /v1/compliance/activities?activity_types[]=design_systems_migration_stop_requested
```

This activity means a member asked to stop a migration of Claude Design projects to claude.ai artifacts before it ended. From that point the migration starts publishing no further projects, but it does not interrupt any project it is already publishing, which can account for the late artifacts.

Repeated attempts will not show up as repeated events. Only an accepted stop request is recorded, and there is at most one for each migration.